**Do we have to update the channel default whenever a new model arrives?**

*I figured our Slack channel's default model is pinned, so somebody has to go bump it each time we get a newer Sonnet. Right?*

Not if the default was set as a family. In Claude Tag, on Team and Enterprise plans, a channel default requested as a model family rather than a specific version keeps tracking that family. For example:

```text
@Claude use Sonnet for this thread, and make it the default model for this channel.
```

Because this names Sonnet without a version, new threads in the channel start on a newer Sonnet model once your organization gets one, and nobody has to touch the setting. The tracking behavior depends on having asked for the family.